# What the self-hosted Stop hook needs for a commit and push to work

The Stop hook on a Claude Code self-hosted runner, `stop-hook-nudge.sh`, only prompts Claude; it doesn't commit or push anything itself. Two things must be in place for Claude's git commands to succeed. The first is a git identity: set `user.name` and `user.email` in the runner image, or start the runner with `--configure-git`. The second is push credentials: use Anthropic-managed git, or supply credentials through git config shipped in your image. Self-hosted environments are in public beta on Team and Enterprise plans.